**Size limits on `browser_state`?**

For the Claude API's browser use tool (`browser_toolset_20260801`), the API enforces these limits on `browser_state`, the content block in which your application reports its tabs:

- Each `tab_id`, `title`, and `url` can be at most 4,096 characters long.
- A `tab_id` must be non-empty.
- None of those three values may contain control characters, newlines included, or Unicode line or paragraph separators.
- One block can list at most 100 tabs and 200 state changes.

Titles and URLs come from the page, so check them against the length and character rules before you build the block. Only `tab_id` has the non-empty requirement; a freshly opened `about:blank` tab can be reported with `"title": ""`.